**External Storage in the order of retirement**

In the Claude Admin API, External Storage means the record that Anthropic holds for a customer-owned bucket used with Enterprise Frontier Safeguards (EFS, in beta). A delete acts on that record only, and the bucket remains. For an Amazon S3 bucket, the delete is step three of four, and the order matters:

1. Detach the bucket from each workspace.
2. Keep the bucket while it drains.
3. Delete its External Storage.
4. Remove Anthropic's access.